The plan brief of `/math-proof:siege`, a Claude Code skill in Anthropic's math-proof plugin, advises the judge on how many queries to write while the [GOAL] line, the ledger entry stating the headline claim, is still OPEN. A query is a question answered by one worker sub-agent. Because parallel queries are "cheap and independent", the judge should prefer using most of the round's budget. The brief adds that the queries should be genuinely different attempts at the target and not rewordings of one attempt.